A short explanation of how automatic recording works is shown to someone dictating to Claude from the Android home screen for the first time. A person who has not yet allowed voice permissions may have to grant those as well. This first-use explanation belongs to voice dictation launched with the microphone button of the Claude Android widget, a feature for devices on Android 8.0 Oreo or later.